**One parser for chat tags and remote session tags**

Code that already parses tags on chats from the Claude Compliance API can handle cloud sessions too, since the two formats match. Owners can mark their sessions with something like a cost code, provided the session sits outside any project and their Claude Enterprise organization is among those eligible for the feature. Whether you list sessions with `GET /v1/compliance/apps/sessions/remote` or fetch one transcript from `GET /v1/compliance/apps/sessions/remote/{session_id}/messages`, the field to read is the `tags` object.